The LICENSE.md file in the GitHub repository anthropics/claude-agent-sdk-typescript sets out the terms for the Claude Agent SDK for TypeScript, the library for programmatically building AI agents with Claude Code's capabilities. Its text reads: "© Anthropic PBC. All rights reserved. Use is subject to Anthropic's Commercial Terms of Service." The file links those terms at https://www.anthropic.com/legal/commercial-terms. Anthropic PBC is therefore the named copyright holder, and the Commercial Terms of Service are the document that governs use of the SDK.